**Q: Started a span around my Claude call in Go with `_, span := ...Start(...)`, yet the Anthropic SDK span isn't nested under it. What did I miss?**

You discarded the context. `Start` returns a new `ctx` along with the span, and that returned `ctx` is the one the Anthropic Go SDK call has to receive in order to nest under your OpenTelemetry span. Keep it, defer the span's end, and pass it along:

```go
ctx, span := otel.Tracer("my-service").Start(ctx, "summarize_issues")
defer span.End()

message, err := client.Messages.New(ctx, params)
```

`"my-service"` names the tracer and `"summarize_issues"` names your span. With the returned context passed in, your span contains the SDK span, and the SDK span contains the Claude API span.